**Besides the HTML, do I get anything I can skim as plain text when `/claude-api hillclimb` wraps up? And where does it land?**

You do. When `/claude-api hillclimb` finishes improving a Claude-powered app against its eval, a short text report is written in parallel with the final `narrative.md` (status table and executive summary) and `report.html` (the per-case view). Its location depends on your choice: it becomes the PR description if you want a pull request, and a markdown file if you don't. Treat it as a companion to `report.html`. It points there for per-case detail and for transcripts, if the full viewer was built, or trace files, if the lite version was. It neither copies that material inline nor takes the place of the HTML report.